**Why the amount of thinking can change after moving from Claude Sonnet 5.5 to 5.6**

An application that switches from Claude Sonnet 5.5 to Claude Sonnet 5.6 can behave differently without any API error if it relied on the default effort level. The older model runs at `high` when nothing is specified, and the newer one runs at `medium`. Explicitly requesting `high` keeps the same level on Claude Sonnet 5.6. A matching label still doesn't guarantee a matching amount of thinking, because a given level means something different on each model. Testing multiple effort levels against your real workload shows which one fits.